Claude for Word is an add-in for Microsoft Word that brings Claude into the document workflow. Inside Word, it answers questions about a document with clickable section citations, edits selected passages while preserving formatting, reviews counterparty redlines, works through comment threads, and fills templates in the document's own styles. The add-in is generally available, and four Claude plans include it: Pro, Max, Team, and Enterprise.